**Briefing: what session-report reads and what it flags**

**Purpose.** Session-report is a skill in Anthropic's `anthropics/claude-plugins-official` GitHub repository, at `plugins/session-report/skills/session-report/SKILL.md`. Working from the transcripts under `~/.claude/projects`, it creates one self-contained, explorable HTML report on Claude Code session usage and saves it in the current working directory. The report deals with tokens, cache, subagents, skills and expensive prompts.

**Data.** A bundled analyzer writes its output to `/tmp/session-report.json`. Claude is instructed to read that file and skim these sections:

- `overall`
- `by_project`
- `by_subagent_type`
- `by_skill`
- `cache_breaks`
- `top_prompts`

**How `top_prompts` counts.** Subagent tokens are already included in this section. It also rolls task-notification continuations into the prompt that originated them.

**Warning signs.** The skill lists five things for Claude to look for when it writes the report's findings. Three have numeric thresholds: a cache-hit rate below 85%, a single prompt that accounts for more than 2% of total tokens, and subagent types that average more than 1M tokens per call. The other two are described without a number: a project or skill that consumes a disproportionate share, and cache breaks that cluster.

**How the points connect.** Because `top_prompts` already counts subagent tokens and continuations under the originating prompt, its figures include that work when Claude checks whether any single prompt passes the 2% mark.